**Adding MCP servers without filling the context window**

Connecting more Model Context Protocol (MCP) servers to Claude Code costs little context when tool definitions are held back until Claude has a use for them. In that arrangement, only two things enter the context at session start: the names of the tools and the server instructions. This deferral is called MCP tool search. One exception is an Azure-hosted Microsoft Foundry deployment, which rejects it, so tools load upfront there.